**Q: I've been building Better Stack dashboards by hand for ages. Am I right that the Claude plugin has tools for dashboards and charts, and for alerts on charts as well?**

Yes, it has both. The Better Stack plugin for Claude lists dashboard and chart tools in its Claude plugin marketplace entry: `create_dashboard`, `add_dashboard_section`, `add_chart_to_dashboard`, `chart` and `chart_building_help`. For chart alerts, it lists `chart_alert`, `chart_alerts`, `chart_alert_help` and `create_chart_alert`. Each group includes a tool whose name ends in `_help`, one for building charts and one for chart alerts. Building dashboards is among the tasks that the listing says the agent can carry out in natural language once Claude is connected to your Better Stack data.